**Couldn't I just add "penalize repetitive style across stories" to my comparison judge's rubric? My Claude story generator needs variety.**

That instruction won't work, because the limit is structural. A per-case pairwise judge sees one input and two candidate outputs at a time, so it has no view across cases. Mode collapse, where all the app's outputs converge on a single style, only shows up when you look at the set. Every story could share the same voice and shape and still be rated better than its baseline counterpart, case after case.

If that risk applies to your app, keep the pairwise judge for quality and add a programmatic or set-level diversity metric beside it.